**Resuming after a crash in Claude Code 2.1.359**

Resuming after a crash gained an extra check in Claude Code 2.1.359, released January 5, 2027. When a crashed session is resumed, Claude looks at whether a background command caused the crash, and it does so before running that command again. To see the installed Claude Code version, run `claude --version`.